Interactions specific to Humach, and interactions specific to its customers, are handled by a framework that brings AI functions into mAI Pilot, the platform of this customer experience company. Claude in Amazon Bedrock powers it. Humach built it jointly with the AWS partner Innovative Solutions, and the Claude case study on Humach calls it the Custom Language Model framework, abbreviated CLM.